Before automating role changes for Claude Enterprise, check who controls roles. Where the identity provider does, through advanced SSO or advanced SCIM provisioning, the Admin API answers role updates with 400. Otherwise a non-administrative member can be set to `user` or `managed` and nothing else. Here a Python script makes someone a standard member, which needs only the `write:members` scope (choosing `managed` would also need `write:rbac_groups`):

```python
import anthropic

client = anthropic.Anthropic()

member = client.organization.users.update("user_01AbCdEfGhIjKlMnOpQrSt", role="user")
print(member.id, member.role)
```

The Python SDK method doing the work is `client.organization.users.update`.